**I was going to try Claude Cowork with a few quick throwaway prompts first. Good plan, or is there a better way to start?**

Anthropic's Claude Cowork product guide advises against it: "Don't start with a toy prompt." It recommends picking one real task you were about to do yourself. Its reasoning is that one real task teaches you more than ten demos about Claude Cowork's strengths, its weaknesses, and the kind of context it needs. The guide suggests three starters. You can point Claude Cowork at a folder of PDFs and ask for a one-page brief, have it draft a status update from last week's messages in one Slack channel, or give it a messy spreadsheet and ask it to clean the columns and produce a chart.